Canva's designers use Claude to simulate and iterate user testing of Canva templates, according to Anthropic's customer story about the company. In this design prototyping work, Claude populates the templates with content taken from screenshots. A related use is component building: teams at Canva build interactive components with Claude that can be tested with real users without drawing on developer resources.